Model controls in Claude Enterprise work at two levels, entitlements and defaults. Entitlements determine which models a team can access, while defaults set which model a new conversation starts on. Anthropic's August 2026 cost guide gives an example of combining them: admins can entitle the teams doing the hardest work to the most capable models and default everyone else to Sonnet.